**Claude API user profile responses have no `enforcement_status`, and filtering the list on it gives a 400. I've always sent the user profiles beta header. What gives?**

That header is the likely cause. When a request's `anthropic-beta` header contains `user-profiles-2026-09-04` or an earlier user profiles beta, two things happen:

- Responses leave out the `enforcement_status` and `enforcement_actions` fields.
- The `enforcement_status[]` list filter returns a `400`.

Those fields describe the restrictions and bans open on a user profile. A request carrying this header won't include them:

```
anthropic-beta: user-profiles-2026-09-04
```

Remove that beta from your requests to get the fields. Do this too in any handler you build for the user profile events of organization webhooks (beta, with delivery of those events not live), since the handler reads these fields.